# Anatomy of the `tools` array on a Claude Managed Agents agent

Two kinds of entry can share the `tools` array that the TypeScript SDK passes to `client.beta.agents.create` (beta namespace). They are told apart by `type`.

```typescript
const agent = await client.beta.agents.create({
  name: "Test Helper",
  model: "claude-opus-5-6",
  system: "You are a senior code reviewer.",
  tools: [
    // Entry 1: the built-in toolset
    {
      type: "agent_toolset_20260401",
      default_config: { enabled: true, permission_policy: { type: "auto" } },
      configs: [
        { name: "web_fetch", enabled: false },
        { name: "web_search", enabled: false },
      ],
    },
    // Entry 2: a tool that you define
    {
      type: "custom",
      name: "run_tests",
      description: "Run the test suite",
      input_schema: {
        type: "object",
        properties: {
          test_path: { type: "string", description: "Path to test file" },
        },
        required: ["test_path"],
      },
      permission_policy: { type: "auto" },
    },
  ],
});
```

Entry 1 brings in the built-in tools as a group. Its `default_config` enables them under the `auto` permission policy, and its `configs` list then switches off `web_fetch` and `web_search` by name.

Entry 2 declares a single custom tool, which is why its shape differs. Besides `type: "custom"`, it supplies a `name` and a `description`. The `input_schema` is JSON Schema, here an object with one required string property called `test_path`. The custom tool has its own `permission_policy`, placed directly on the entry and not inside a `default_config`.

Under `auto`, a call can pause until you approve it. An unattended run should answer `deny`, and allowing every paused call is never the right handling.

The system prompt is not part of `tools`. It is the sibling `system` string on the same create call. Because agents are persistent, make this call once during setup, store `agent.id`, and reuse that ID for later sessions.